**Q: Eksplane plugin: how many skills, and what are they called?**

Six. The Eksplane plugin in the Claude marketplace includes add-environment, deploy, onboard-app, review-plan, setup and try-it. In brief, add-environment adds an environment to an existing cluster, deploy applies changes and ships an application release, onboard-app prepares an application to run on Eksplane, review-plan reviews a Terraform plan before it is applied, setup installs the Eksplane AWS/EKS platform from a fresh checkout, and try-it runs the platform without an AWS account. The read-only Eksplane MCP server is also included with the plugin, listed apart from these six skills.